The `claude-api` skill works out a project's language by itself. This Agent Skill, which provides Claude with Claude API reference material, examines project files and loads the documentation that matches. Examples of the clues it uses are `requirements.txt` for Python, `go.mod` for Go and `tsconfig.json` for TypeScript. The developer steps in when several languages appear in one project: in that case Claude asks which one applies.